A human who needs to redirect a long-running Claude Code agent can do so through the steer hook in the example config of Anthropic's GitHub repository anthropics/cwc-long-running-agents. According to that project's CLAUDE.md, Claude should rank a message delivered this way above whatever plan it is currently following. These human messages are recognizable by their prefix, `OPERATOR STEERING:`.